**`prompt.id`**

`prompt.id` is a shared attribute on the events that Claude Cowork exports through OpenTelemetry monitoring, a feature of Team and Enterprise plans. It links every event triggered by a single user prompt. Because those events have the attribute in common, a security or operations team can use it to reconstruct everything Claude did in response to one input.